**GitHub worked with Claude in our Slack channel last week. Now it can't find the repo. Should I reinstall the GitHub App?**

Leave the installation for last. When Claude Tag says in a channel that it has no GitHub access or can't find a repository, there are three causes, and you check them in this order:

1. **Grant**: the repository isn't granted to the channel.
2. **Thread**: the thread is stale, so test in a fresh one.
3. **Installation**: the GitHub App installation doesn't cover the repository.

The checks and their order are the same whether GitHub never worked in the channel or worked and then stopped. For GitHub Enterprise Server repositories, the github.com App install doesn't apply, so confirm the GHE host is registered instead.